Gaming presentations, nightlife venues, luxury brands, creative agencies and the entertainment industry are the five uses that Anthropic's theme-factory skill recommends for one of its themes. That theme is Midnight Galaxy, which has a deep purple base color. The recommendation appears in `skills/theme-factory/themes/midnight-galaxy.md` within the anthropics/skills repository on GitHub.